**`chat_enabled` and `chat_cowork_unified_enabled`**

`chat_enabled` is a boolean in the Claude Compliance API's effective organization settings, the enforced state of an organization after all policies are applied. It matches the admin setting "Chat" and tells you whether members can use chat. The same setting also controls whether members can use projects outside Cowork. `chat_cowork_unified_enabled` matches the admin setting "Chat and Cowork unified" and reports whether unified Chat and Cowork is on. Both are read with GET `/v1/compliance/organizations/{organization_id}/settings`.